**Questions and Answers on the Lusha Plugin for Claude**

**What is the Lusha plugin for?**
It is a Claude marketplace plugin (claude.com/marketplace/plugins/lusha) for prospecting, enriching and building call-ready lead lists with Lusha's B2B intelligence platform. Verified phone numbers, company signals and lookalike targeting are the three features that its listing headlines.

**What does lookalike targeting mean in practice?**
The plugin includes a component called lookalike-prospect, which takes a set of references and finds companies or contacts similar to them. It then adds verified phone numbers to what it found. A user might invoke it by saying "find companies like my best customers".

**Can the plugin write sales messages?**
Yes. A component named outreach-sequence drafts personalized B2B outreach: Email 1, optional Email 2 and 3, and copy for LinkedIn.

**Whom does outreach-sequence write for, and what does it work from?**
It drafts for contacts the user already has. Two things feed the drafts: Lusha buying signals and a positioning brief from another component, outreach-research. That brief sets out what the user's company sells, to which personas, with what proof and against which competitors.

**What does the listing say about compliance?**
According to Lusha's listing in the Claude marketplace, Lusha is backed by GDPR, CCPA, SOC 2 Type II and ISO 27701 compliance.